Cleanup or archiving jobs can interfere with Enterprise Frontier Safeguards (beta) if they touch the JSON files that carry Anthropic's investigation requests. Anthropic changes those files where they sit, and it writes no closed version if it can't locate a valid one. Moving or editing them is therefore off limits, as is deleting one whose `status.type` is still `open`. These are Safety Case files, stored on Amazon S3 at `review-cases/<id>.json`. Their `rvc_` ID is shared by the Safety Cases API and by your response file under `review-responses/`.